On a programming course platform, each submitted assignment should get its own review run from the same grading assistant. The assistant already exists as an agent in Claude Managed Agents, along with a cloud environment made by `client.beta.environments.create`. What starts each run is a session, and a session requires an agent that was created beforehand. In the Ruby SDK:

```ruby
session = client.beta.sessions.create(
  agent: {type: "agent", id: agent.id, version: agent.version},
  environment_id: environment.id,
  async_tools: {type: "enabled"},
  title: "Quickstart session"
)
puts "Session ID: #{session.id}"
```

The typed hash names both the agent's ID and its version, and the shorter `agent: agent.id` is accepted as well. Model, system prompt and tools come from the agent object. The platform keeps `session.id`, which identifies the session in later calls such as sending a message or opening the event stream.